**Which events can I send while the session is idle with `requires_action`? Experienced with the older behavior, unsure what changed.**

A Claude Managed Agents session created with async tools accepts a `user.message` at `requires_action` (the stop reason for an idle with calls waiting on you). A `system.message` may follow it in the same request. In Python:

```python
message = {"type": "user.message", "content": [{"type": "text", "text": "Status?"}]}
client.beta.sessions.events.send(session.id, events=[message])
```

Some requests still get a 400 in that state. Examples are a `user.define_outcome`, and a request that bundles a `user.message` with a `user.interrupt`. A `user.message` sent when the session is at its budget is rejected with a 400 too.